**I want old tool output removed, not summarized**

*My agent on the Claude API piles up huge tool results, and old thinking blocks too. I don't need a recap of them, I'd just like them cleared out according to some rule. Can compaction be set up to do that?*

The feature you want is context editing. On the Claude API, context editing clears old tool results or old thinking blocks by rule.

Compaction, which is in beta, does a different thing: it replaces the older turns of a conversation with a summary that Claude writes on the server. Use compaction when you want earlier turns condensed into a summary, and use context editing when stale tool results or thinking blocks should be cleared without being summarized.